A developer inherits a home-appliance support chatbot that shows the manual excerpt behind each troubleshooting tip. An old comment in the repository describes the feature's data-handling status without saying which API call it refers to, and he wants to correct it while documenting the codebase.

The excerpts come from citations, the Claude API feature that returns exact supporting passages from supplied documents. Its data-handling status has two parts. Citations are eligible for zero data retention (ZDR), with restrictions applying to Covered Models, and they are eligible for HIPAA readiness. For both, the applicable endpoint is `/v1/messages`, and no other endpoint is listed for citations.

That endpoint is the Messages API, called in the Python SDK with `client.messages.create`. The developer confirms that the chatbot sends its manuals through that method as `document` blocks with `"citations": {"enabled": True}`, then rewrites the comment to name `/v1/messages` and the Covered Models condition.